A two-person startup offers a Zoom chat bot that posts reminders for sales teams. Diego, the founder who writes the code, wants his server to notice when a customer adds the bot and when a customer takes it away.

Two webhook events mark those moments. A webhook event is a request sent to the bot's server to report that something happened. According to the Team Chat webhook events reference in the partner-built Zoom plugin, which lives in Anthropic's knowledge-work-plugins GitHub repository, the Zoom Chatbot API sends `bot_installed` when the bot is added to an account. It sends `app_deauthorized` when the bot is removed or the app is deauthorized.

Diego adds a branch for each one in his handler, the code that receives events. His `app_deauthorized` branch has to cover both removal of the bot and deauthorization of the app, as the reference lists both under that name.